**Q: Java dev here. Does `readOnly` on a Claude Tag domain entry tell me that Claude can only make GET-style requests to that host?**

It doesn't. In the beta Claude Tag API for Claude Enterprise organizations, that boolean is `read_only` (`readOnly` in Java and PHP, `ReadOnly` in C# and Go), and it says whether the API can modify the entry. `true` means the entry has a setting that the API can't set, so updates and deletes return `400` with `domain_read_only`. What you have in mind is closer to the **Read-only** label in claude.ai, which describes the methods that an entry allows. The boolean has no connection to that label, and it's also unrelated to Claude Tag read-only mode. For methods, look at `methods` inside `match`.